**`claude --debug` and plugin MCP server errors**

`claude --debug` starts Claude Code with debug logging, and the log records the error that a plugin's MCP server printed while starting. The flag doesn't print to the terminal, so you have to open the log file yourself.

```shell
claude --debug
```

The log is at `~/.claude/debug/<session-id>.txt`, where `<session-id>` stands for the ID of the session.